Which model can a white-label software-documentation generator default to when each customer hosts it on a different cloud? Its long reference chapters need to survive being cut off, which is the job of Resumable Messages. This beta (header `resumption-2026-10-08`) continues a paused turn in a later request by means of a resumption token.

Six models appear on the Messages API lists of all four of Amazon Bedrock, Amazon Bedrock (bedrock-runtime), Claude Platform on AWS and Microsoft Foundry (hosted on Azure):

- Claude Opus 5.5, Claude Opus 5 and Claude Opus 4.8
- Claude Sonnet 5.5 and Claude Sonnet 5
- Claude Haiku 5.5

Any of these works as the shared default. Two platform limits remain: neither Bedrock offering has the feature in AWS GovCloud, and bedrock-runtime customers must call InvokeModel, since Converse isn't supported.